An agency builds hotel websites for many clients: some in Ruby, some in PHP, and one booking kiosk in C#. A developer is writing a wiki cheat sheet so colleagues stop guessing class names when they add a Claude-powered concierge through Google Cloud.

The Anthropic SDK in each language has one client per offering. For Claude Models on Google Cloud (Anthropic managed), where Anthropic operates the Claude API, the sheet lists:

```text
C#:   AnthropicGoogleCloudClient
PHP:  Anthropic\GoogleCloud\Client
Ruby: Anthropic::GoogleCloudClient
```

For Claude Models on Google Cloud (Google managed), which Google operates within Google Cloud's Agent Platform, it lists:

```text
C#:   AnthropicVertexClient
PHP:  Anthropic\Vertex\Client
Ruby: Anthropic::VertexClient
```

Each language keeps its own punctuation: C# runs the words together, PHP separates them with backslashes, and Ruby puts `::` after `Anthropic`. Within a language, the only difference is `GoogleCloud` versus `Vertex`.